A commercial counsel reviewing a summary of contract changes wants to check every statement against the signed documents, and has no time to hunt through forty pages for each one. In Anthropic's claude-for-legal repository, the commercial-legal plugin's amendment-history skill has a section reference rule for Mode 1, its summary of all changes. Every finding must include an inline section reference so that the reader can verify it against the source document without searching. The skill's example reads: "Termination for convenience (§12.3): Added. Customer may terminate on 90 days written notice with no fee after the initial term." When a provision spans multiple sections, or its section number changed across amendments, Claude is told to cite all the references, as in "Indemnification (§9.1 base; §9.1 restated in Amendment 5)". The counsel can turn directly to each cited section.